David Loker, CodeRabbit's VP of AI, used a side project to illustrate implicit assumptions in Anthropic's May 27, 2026 article. He spent hours iterating with a coding agent on a memory system until everything ran. When he asked how to use it, the instructions told him to pass in a user token, but there was no login page. He had specified that the system required users and never said they needed a way to sign in. His conclusion: "In AI workflows, late validation can be very expensive."